**Two oddities since launch: a surprise model and some 400s. Are these bugs?**

*We enabled refusal fallback on the Claude API last sprint.*

Both are recognized troubleshooting cases for server-side fallback, the beta that retries classifier-refused requests on another model (also in beta on Claude Models on Google Cloud, Anthropic managed).

For the unexpected model, check whether you send `"default"`. The refusal's category then selects the model, under routing that Anthropic can change. Naming models in a list gives you control.

For errors on the `fallbacks` field, a 400 results from a list outside one to three entries, or an entry key other than `model`, `max_tokens`, `thinking`, `output_config`, and `speed`. Sending `"default"` with `server-side-fallback-2026-06-01` also returns a 400, as does any `server-side-fallback` beta other than that one and `server-side-fallback-2026-07-01`.